Two analysts at a payroll software firm are arguing. One has interviews in which customers praise the new reports page; the other has support tickets full of complaints about it. They want to know which set of evidence to believe. The synthesize-research skill in Anthropic's product-management plugin treats such disagreement between sources as interesting, because it may reveal different user segments or contexts. The useful next step is to look at who gave the interviews, who filed the tickets, and in what circumstances each group used the page.

The skill also says that a finding supported by multiple sources and methods is much stronger than one supported by a single source. Combining sources in this way is what it calls triangulation. A point that appears in both the interviews and the tickets therefore carries more weight than one found in only one of them.